**Seven claims in this Google token. Which ones identify my service account to the Claude API?**

Two of them, used together. A decoded Google identity token for Workload Identity Federation (WIF) holds `iss`, `aud`, `sub`, `azp`, `email`, `email_verified` and `exp`. Your Anthropic federation rule should match both `sub` and `email`.

The `email` claim is the service account's human-readable address. The `sub` claim is its opaque numeric unique ID, which Google never reuses. Pinning `sub` protects the rule if someone deletes the account and later creates another with the same email.

The rule's `match` block looks like this:

```json
"match": {
  "audience": "https://api.anthropic.com",
  "claims": {
    "sub": "104892101234567890123",
    "email": "inference-worker@my-project.iam.gserviceaccount.com"
  }
}
```

Request the token from the metadata server with `format=full` so that `email` is present.